**Claude Tag read-only mode in two workflows**

Read-only mode is a Claude Tag control that an organization owner turns on or off. It restrains changes made by hand and doesn't block API requests. That combination makes it useful in two workflows built on the Claude Tag API, a beta that only Claude Enterprise organizations can use.

**Holding a synced configuration steady.** When Slack channel settings live in a repository and a job pushes them through the API, people may edit settings between runs. Asking an owner to enable read-only mode stops most of those manual changes, though not necessarily all. The job's own requests still go through.

**Restricting Claude to approved channels.** Here the mode appears twice in a one-time procedure, which starts only after approved channels are turned on, because it switches Claude off in channels that are in use:

1. If read-only mode is on, the owner turns it off.
2. The owner turns off the default named **Enable Claude Tag in Slack**, found on the **Slack** page of Claude Tag settings in claude.ai (https://claude.ai/admin-settings/claude-tag/channels/slack).
3. The owner turns read-only mode on, which stops people from turning Claude on by hand.
4. Every channel and workspace is audited, and `enabled` is cleared wherever a workspace or unapproved channel stores `true`.

Step 4 follows step 3 without conflict, since clearing is an API request. It is needed because a workspace or channel can store its own `true` regardless of the organization default. In Python, with an Enterprise Admin API key in `ANTHROPIC_API_KEY`:

```python
client = anthropic.Anthropic()

client.beta.organization.claude_tag.slack_channels.update(
    "slch_011CZkZmRt4vNq8sHbYw2KdX",
    settings={"enabled": None},
)
```

Sending `None` (`null`) makes the channel inherit `enabled` again.